The `solo` role in the litigation-legal plugin's `cold-start-interview` skill (anthropics/claude-for-legal) yields a combined practice profile. It has the solo structure of caseload, fee structure, client expectations, statute-of-limitations (SOL) tracking, retainer or contingency, and office management, plus the firm-associate sections on case theory and seed brief (a prior brief in house style). The in-house reserve, ASC 450, board-memo and settlement-authority-ladder-to-GC (general counsel) sections are omitted entirely. According to the skill, they are the wrong frame for a solo practice, and including them even as placeholders adds noise rather than structure.